Users of a published OAuth app may see the homepage's hostname where the app's name and logo used to be, which is how an app looks while a change is in review. Among redirect URI edits, just one leads there: registering a non-local URI on a domain outside the proven domains of the homepage and the existing redirect URIs. Prove that URI's domain and the homepage's domain in the Claude Console first. Sign in with Claude (beta) treats this case as a URI on "any other domain".